A message thread on the Claude API doesn't accept `instructions`, the threshold compaction parameter that supplies a custom summarization prompt. Threshold compaction (beta) summarizes older context at a token trigger, and on requests with `tools` it can return a `compaction` block with `content: null` if the requested model calls a tool mid-summary. The normal prevention, an `instructions` prompt saying not to call any tools, therefore can't be set that way for a thread.